`handler` is the exported async function that holds an action's logic in the email-agent demo (anthropics/claude-agent-sdk-demos). It takes the action's `params` and a `context` of type `ActionContext`, and it returns `Promise<ActionResult>`. The TypeScript action file imports three types from `'../types'`: `ActionTemplate` for its `config`, plus `ActionContext` and `ActionResult` for the function's signature.

```typescript
import type { ActionTemplate, ActionContext, ActionResult } from '../types';

export async function handler(
  params: { name: string },
  context: ActionContext
): Promise<ActionResult> {
  // read, update and save state, then return an ActionResult
}
```